**I'm new to Linux. I type `claude-science` and the terminal says `command not found`, even though it's installed. Did I do something wrong?**

Nothing is wrong with the install. On Linux, the `claude-science` command for the Claude Science desktop app installs to `~/.local/bin`. Your shell finds commands by looking through a list of folders called the PATH, and `command not found` here means that `~/.local/bin` isn't on that list. Add `~/.local/bin` to your PATH in your shell profile, then open a new terminal and try again.

Be aware that the standalone desktop app has closed and Claude Science is now in Claude; access ended on December 16, 2026 (January 8, 2027 for Enterprise).